**Do I have to build every tool myself on Claude Platform?**

*Q: Just getting started with the Claude API. I know how to write a custom tool, but do I really need to hand-roll basics like searching the web?*

A: No. Claude Platform includes built-in tools, which are capabilities so commonly needed that Anthropic ships them ready-made as an alternative to writing a custom tool. They fall into two groups, separated by where they execute. Server tools, such as web search, code execution and web fetch, run on Anthropic's infrastructure. Client tools, such as memory and bash, run wherever your own code runs. For web search, then, you declare the server tool and Anthropic carries out the search. Custom tools remain available for whatever else you want to build.